**Q: Slack won't add Claude to my existing DM ("Agents can only be added at the start of direct messages."). How do my colleague and I keep going with it?**

Claude Tag gives you two places to continue. To keep the same people involved, take the option in Slack's notice that moves the conversation to a private channel that includes Claude, then mention `@Claude` in the new channel. If Claude stays silent there or answers with a setup notice, check whether it's in the channel and whether Claude Tag is turned on for it; setup notices need your Claude admin. If you only need Claude for yourself, message it directly in a one-to-one DM instead.